The TinyFish plugin for Claude exposes its search, fetch and automation features through the tools `search`, `fetch_content`, `run_web_automation` and `run_web_automation_async`. Runs are managed with `get_run`, `list_runs` and `cancel_run`. For batches, the plugin provides `batch_status` and `batch_cancel`. All nine names appear in the tool list on TinyFish's Claude marketplace page.